**We use Claude Code via Microsoft Foundry, and this morning it says `Microsoft Foundry authentication failed`. How do I get going again?**

Start by refreshing whichever Azure credential you configured. For an API key, rotate `ANTHROPIC_FOUNDRY_API_KEY`. For a token, mint a new `ANTHROPIC_FOUNDRY_AUTH_TOKEN`. If you rely on the default Microsoft Entra credential chain, let it sign in again:

```bash
az login
```

When the credential is already current, look at access next: check your Azure RBAC configuration to confirm that the identity can reach the Foundry resource.

One case skips all of this. If the hint says credentials are managed by this environment, the app that launched Claude Code owns the credential, and you should retry or contact your administrator.